# Can an existing class serve as the schema? A checklist for C# and PHP

Many applications already have a class for the data they want Claude to extract. With JSON outputs, the structured outputs feature in which Claude's reply follows a JSON schema, the C# and PHP SDKs both derive the schema from a class and transform it. They differ in what the class must contain and in how it is attached to the request.

**C#: use the type as it stands.** A plain class or record qualifies:

```csharp
public record ContactInfo
{
    public string Name { get; set; } = "";
    public bool DemoRequested { get; set; }
}
```

The type is named once, in `client.Messages.Create<ContactInfo>(...)`. The `MessageCreateParams` object sets `Model`, `MaxTokens` and `Messages` and says nothing about the format.

**PHP: check three things first.**

- The class implements `Anthropic\Lib\Contracts\StructuredOutputModel`.
- The class uses `Anthropic\Lib\Concerns\StructuredOutputModelTrait`. The interface and the trait are both needed.
- Its properties have PHP 8 type declarations, because those types are what the SDK turns into the schema.

```php
use Anthropic\Lib\Concerns\StructuredOutputModelTrait;
use Anthropic\Lib\Contracts\StructuredOutputModel;

class ContactInfo implements StructuredOutputModel
{
    use StructuredOutputModelTrait;

    public string $name;
    public string $email;
    public string $plan_interest;
    public bool $demo_requested;
}

$client = new Client();

$message = $client->messages->create(
    maxTokens: 1024,
    messages: [['role' => 'user', 'content' => 'Extract the contact: Lee Park (lee@example.com) asked about Enterprise pricing.']],
    model: 'claude-opus-5-6',
    outputConfig: ['format' => ContactInfo::class],
);
```

Unlike the C# call, the PHP call names the class inside its arguments, in `outputConfig`. Afterward, `$message->parsedOutput()` holds a typed `ContactInfo` if parsing succeeded, and `null` or an error array if it did not, so the value should pass an `instanceof` test before its fields are read.